**ai-crm-setup**

`ai-crm-setup` is included in AI CRM by MakeBox, a plugin listed in the Claude marketplace. It guides a user down one of two paths. The first is connecting an existing CRM (customer relationship management) location to MakeBox MCP, provided the location is compatible. The second is finding a MakeBox CRM plan, which the listing says is sold separately.